Two engineers at a ferry operator edited the same Go file in one week. One renamed the remote tool server to `sailings` where its address is declared. The other left `timetable` in the tool list. The request now carries two different labels for one server.

Their code uses the Claude API's MCP connector (beta), which gives Claude the tools of an MCP server. In the Anthropic Go SDK, the toolset points at its server by name, so two strings have to match: `Name` in `anthropic.BetaRequestMCPServerURLDefinitionParam` and `MCPServerName` in `anthropic.BetaMCPToolsetParam`.

```go
MCPServers: []anthropic.BetaRequestMCPServerURLDefinitionParam{
    {URL: "https://mcp.example.com/mcp", Name: "my-server"},
},
Tools: []anthropic.BetaToolUnionParam{
    {OfMCPToolset: &anthropic.BetaMCPToolsetParam{MCPServerName: "my-server"}},
},
```

Keeping the name in one Go constant and using it in both places prevents the drift. The request goes through `client.Beta.Messages.New` with `anthropic.AnthropicBetaMCPClient2025_11_20` in `Betas`.